The Claude apps Gateway fits alongside an organization's existing Azure controls and adds three things for developer tools such as Claude Code running on Microsoft Foundry: per-user identity, dollar caps, and team attribution. Anthropic describes it this way on the page for its webinar "Claude in Microsoft Foundry: control the cost, prove the value," scheduled for November 12, 2026.